**Q: Can one Enterprise Admin API key manage Claude Code managed settings per group, across all our linked orgs?**

Per group, yes; across organizations, no. Both scopes of the Claude Code Managed Settings API (in beta) act only on the organization where the key was created.

`read:claude_code_managed_settings` shows whether settings apply organization-wide or by group, the order of the groups, each group's settings, and the defaults for everyone else.

`write:claude_code_managed_settings` lets the key switch between organization-wide and by-group application and reorder the groups. It also creates, replaces and deletes a group's settings, and it sets, replaces and clears the default settings.